Restyling a shared tracker without disturbing its entries or task statuses is something Claude can do on request, and it can revise the content as well when that is what a teammate wants. Such requests can be made from the comments on a shared artifact in Claude: a teammate leaves feedback, and a user asks Claude to carry out the update there.